`FlexibleOrchestrator`, the Python class in the Claude Cookbook orchestrator-workers tutorial (December 19, 2024), has an orchestrator LLM plan subtasks, runs a worker LLM for each, and returns the results side by side:

```python
return {
    "analysis": analysis,
    "worker_results": worker_results,
}
```

No synthesis step compares or merges them, so contradictions remain. In the sample run, the technical-specifications and benefit-practical versions described an 18/8 stainless steel bottle, while the lifestyle-emotional version said it was crafted from 100% recycled ocean-bound plastic.